**Passing findings between Claude Code sessions you run**

Two Claude Code sessions that you started separately may need to share what one of them found or how far along it is. Claude can see a list of your other sessions and message them, whether they run in the cloud, on a different machine, or on this one. Background sessions you dispatched through agent view (a research preview) are covered as well. The capability is called cross-session messaging; it connects existing sessions and is not an approach for running agents.